**First checks for `/etc/claude-desktop-ssh/settings.json`**

`/etc/claude-desktop-ssh/settings.json` holds the time limit on a Claude Desktop SSH host, and a fault in it can stop Claude Code from starting. Select **View details** on the card and check in order. If only the file's contents are wrong, write the file again with your own number and stop. If the details name a file system, changing an owner or mode doesn't help. If they say that `/` or `/etc` is on that file system or shows uid 65534, or name a 9p share, replacing the folder doesn't help either, so follow the details or remove the file, and stop.